Developers calling Claude Opus 4.8 through Amazon Bedrock have to match the model identifier to the Bedrock offering in use, because there are two. Requests on Amazon Bedrock (bedrock-runtime) name the model with a string that begins with `global.`:

```
global.anthropic.claude-opus-4-8
```

On Amazon Bedrock without the bedrock-runtime qualifier, that first segment is absent and the ID begins with `anthropic.`:

```
anthropic.claude-opus-4-8
```